**Four habits from URLs and firewall rules that fail validation**

Prefixing a scheme, appending a port, leading with an asterisk, and ending a `web_fetch` domain with a path are all refused by Claude Managed Agents (beta header `managed-agents-2026-04-01`). `https://example.com`, `example.com:443`, `*.example.com` and `example.com/*` share one correction, shown in this Python SDK entry:

```python
{"name": "web_fetch", "blocked_domains": ["example.com"]}
```

A lone `/` at the end needs no cleanup because the API ignores it. The rule governs `blocked_domains` and `allowed_domains` alike; the scheme, port and wildcard bans cover `web_search` as well.